A merchandising lead wants more repeat orders, but the support team warns that pushing harder brings more returns and unhappy shoppers. Justin Wexler, President of Netomi, used a hypothetical retailer with exactly these clashing goals to explain Netomi's Agentic Digital Experience (ADX). According to Wexler, as a visit unfolds, ADX uses multi-objective optimization, meaning it weighs several goals together: it balances the chance of an immediate purchase against the purchase's effect on returns, customer satisfaction and the longer-term relationship. In his example, a returning customer might see an easy way to reorder something they buy regularly. Someone who just bought that product wouldn't be prompted to buy it again. The team sets those priorities in natural language in Cortex, where Claude reasons through the trade-offs.